**Code review: an inventory feature spanning a Java backend and a TypeScript worker**

The pull request adds an organization inventory built on the Claude Admin API, the API under `/v1/organizations/*` that SDK releases from August 26, 2026 on expose in their beta namespace.

**Comment 1, Java, approved.** The member sync imports `UserListParams` from beneath `com.anthropic.models.beta.organization.*`, which is where the Java SDK keeps its Admin API param builders. The loop is also right:

```java
var params = UserListParams.builder().limit(10).build();
for (var user : client.beta().organization().users().list(params).autoPager()) { /* ... */ }
```

A plain enhanced `for` over `.autoPager()` reaches the members on each page, so the sync needs no cursor handling of its own.

**Comment 2, TypeScript, change requested.** The worker refers to sub-resources by their Python names, `api_keys` and `rate_limits`. The TypeScript SDK spells them in camelCase: `apiKeys`, `rateLimits`, `serviceAccounts`, and `externalKeys` for customer-managed encryption keys (CMEK). If the inventory later covers `serviceAccounts`, note that those endpoints reject API keys and need an `org:admin` OAuth token.

**Comment 3, TypeScript, approved.** The member count iterates correctly, since `for await` over a list call fetches the following pages:

```typescript
let members = 0;
for await (const user of client.beta.organization.users.list({ limit: 10 })) {
  members++;
}
```

**Comment 4, TypeScript, change requested.** The rate limit step stores the first response and labels it the full report. Both rate-limit lists, the organization-wide one and the per-workspace one (`rate_limits` and `workspaces.rate_limits` in Python spelling), have been paginated since launch. Please give them the same `for await` loop that the member count uses.